**Q: Down to the end of my debugging list for a rejected Claude Workload Identity Federation exchange: claims and timestamps are fine. What's left?**

The final manual check is whether Anthropic has your issuer's JWKS, the public keys used to verify the signature. The test depends on `jwks.type`:

- `discovery`: fetch `<jwks.discovery_base or issuer_url>/.well-known/openid-configuration` over public HTTPS on port 443 and confirm that `jwks_uri` resolves.
- `explicit_url`: fetch the JWKS URL directly.
- `inline`: nothing is fetched, so confirm that the signing key hasn't rotated since you registered the keys.

If the issuer just rotated and began signing with the new key right away, `discovery` and `explicit_url` exchanges can fail for up to a minute while Anthropic's cache refreshes.